**We'd like to track when people spin up agent memory stores or rename them. Which Claude compliance events should I be watching?**

Watch two activity types on the Claude Compliance API endpoint `GET /v1/compliance/activities`. `platform_memory_store_created` is recorded when an agent memory store is created. `platform_memory_store_updated` is recorded when a store's name, description or metadata is updated, so renames land there. Each one names the store in `memory_store_id`, which lets you connect a store's creation to its later edits. You can request both with the `activity_types[]` filter, which can't be combined with `exclude_activity_types[]`:

```
GET /v1/compliance/activities?activity_types[]=platform_memory_store_created&activity_types[]=platform_memory_store_updated
```